**Q: Every example I've seen for Claude Code plugin marketplaces uses GitHub. We're on a self-hosted GitLab, so I guess we're out of luck?**

You're not. `github` is only one of several source types for a marketplace, the catalog that Claude Code installs plugins from. In an `extraKnownMarketplaces` entry, the `source` field inside the `source` object names the type, and the types include these:

- `github` takes a `repo`, such as `your-org/your-marketplace`.
- `git` takes a `url`, and it is the type for GitLab or an internal host.
- `url` takes the address of a hosted `marketplace.json`.

For self-hosted GitLab, use the `git` type and give it your repository's `url`.